Five roles were targeted, yet the destroy plan shows seven going away. A developer at a property-inspection app sees this while helping a customer preview changes to the AWS account that holds its bucket.

The two extra roles follow from a dependency in the Enterprise Frontier Safeguards (EFS) Terraform setup file for Amazon S3 on Claude Platform:

```hcl
resource "aws_iam_role" "transcripts_and_review" {
  for_each   = local.transcripts_and_review_roles
  depends_on = [aws_s3_bucket_policy.retention, aws_iam_role.anthropic]
```

`aws_iam_role.anthropic` holds the five roles for retained data. Since the transcripts and review roles depend on it, as well as on the bucket policy, destroying the five removes these two also. Role names will not reveal the grouping, because both resources use `anthropic-efs-<role_digest>-<role>`. The lines above come from the copy published for review; the file a customer actually runs is the one in the **Connect storage** dialog box.